**`ending_at` on the per-user token usage report**

`ending_at` is an optional date-time query parameter of `GET /v1/organizations/analytics/user_usage_report`, the legacy Claude API per-user token report for Claude Enterprise plans. It marks the end of the range and is exclusive. Left out, it becomes whichever is earlier: the current time, or `starting_at` plus 31 days. No range may exceed 31 days. A value in a minute's last second, such as 23:59:59, is treated as the start of the following minute, and the same holds for `starting_at`.

```
GET /v1/organizations/analytics/user_usage_report?starting_at=2026-03-01T00:00:00Z&ending_at=2026-04-01T00:00:00Z
```